# `.run()` compared with `.handleItem()` in the Anthropic TypeScript SDK worker

A self-hosted environment for managed agents is a work queue, and `client.beta.environments.work.worker(...)` in the Anthropic TypeScript SDK is the helper that services it. The full cycle it composes is: poll, set up the workdir and fetch the session agent's skills, execute tools while heartbeating the work-item lease, force-stop on exit, repeat. The worker can be driven in two ways.

| | `.run()` | `.handleItem()` |
|---|---|---|
| Lifetime | Long-lived | Per item |
| Who claims the work | The worker, by polling | Something else, beforehand |
| Intended place | Your own poller process | A runner such as `runner/runner.mjs` in the claude-quickstarts Vercel demo |
| Input | Options such as `environmentId`, `environmentKey`, `workdir`, `signal` | The `ANTHROPIC_*` env vars |

The long-lived form builds its client from the environment key and uses an `AbortController` whose signal is aborted on SIGTERM:

```ts
import Anthropic from "@anthropic-ai/sdk";

const environmentKey = process.env.ANTHROPIC_ENVIRONMENT_KEY!;
const client = new Anthropic({ authToken: environmentKey });
const ctrl = new AbortController();
process.once("SIGTERM", () => ctrl.abort());

await client.beta.environments.work
  .worker({
    environmentId: process.env.ANTHROPIC_ENVIRONMENT_ID!,
    environmentKey,
    workdir: "/workspace",
    signal: ctrl.signal,
  })
  .run();
```

The per-item form suits the Vercel self-hosted sandbox demo in Anthropic's claude-quickstarts repository, where a Vercel Function has already claimed and acked the item before the runner starts in its Sandbox.

Tool configuration belongs to `worker(...)` itself. It takes the same tool type as `client.beta.messages.toolRunner`, through a `tools` factory that is invoked once for each claimed session with that session's tool context. The default set comes from `betaAgentToolset20260401`, imported from `@anthropic-ai/sdk/tools/agent-toolset/node`, and can be filtered or extended, with `betaZodTool` available from `@anthropic-ai/sdk/helpers/beta/zod`.